**Q: Checking my understanding of the slide code in fsi-strip-profile: the x and y numbers are inches measured from the top-left corner?**

That is correct. PptxGenJS, the library used by the fsi-strip-profile skill in the investment-banking plugin of Anthropic's anthropics/financial-services repository, positions elements in inches. On the skill's 4:3 slide, which is 10 inches wide and 7.5 inches tall, x is the horizontal distance from the left edge, running from 0 on the left to 10 on the right. The y value is the vertical distance from the top edge, from 0 at the top to 7.5 at the bottom.

The skill also instructs Claude to keep all content within the slide's bounds and to leave a 0.3-inch margin on all sides.